The Messages API advisor tool, a server tool identified as `advisor_20260301`, has a counterpart in Claude Managed Agents (beta), but code written for one does not carry over unchanged. Both let a working model consult another model for strategic guidance. On Managed Agents the configuration is the `advisor` member of the agent's `multiagent` block, which lacks `max_uses`, `max_tokens` and `caching`, so those settings have to be dropped. Result handling changes too: `advisor_tool_result` blocks are not used, and the advice is delivered through thread events on the session.